**Decision Guide: Does RingCentral Phone for Claude Fit the Job?**

RingCentral Phone appears among the plugins on the Claude marketplace (claude.com/marketplace/plugins/ringcentral-phone) under the tagline "Calls, SMS, and voicemail". It helps people handle their personal RingCentral communications directly from Claude. Four questions show whether it matches a given need.

**Is the work about your own calls and messages?** If so, it fits. The plugin is designed for individual users who want a faster way to keep up with day-to-day communications.

**Is the goal to administer an account, provision, or manage a system for a team?** Then the plugin is aimed elsewhere. Its listing says the focus is personal communication workflows, not account administration, provisioning, or team-wide system management. The tool list does include `platform_get_account_info_v2`, `platform_read_account_info`, `platform_list_administered_sites`, `platform_list_answering_rules` and `platform_list_extension_phone_numbers`, but the stated focus remains personal communication even with those names present.

**Do you need to send a text as well as look things up?** RingCentral Phone covers that case. In addition to retrieving information, it can help send SMS messages through RingCentral once you are ready to follow up, and `message_store_create_smsmessage` is among its tools.

**Is a beta acceptable?** That is the plugin's status. The marketplace listing describes the beta as an early step toward bringing RingCentral communications into the AI tools people use every day, and states that the experience will continue to improve with feedback.